**How would a health monitor learn that a Claude Managed Agents schedule actually ran last night? I'd rather not poll.**

Subscribe an HTTPS endpoint to the three deployment run webhooks in the Console under Manage -> Webhooks. A deployment run is one execution of a scheduled deployment. `deployment_run.started` arrives when the scheduled run begins. The outcome is then either `deployment_run.succeeded`, meaning the run created its session, or `deployment_run.failed`, meaning it did not create one.

These events cover scheduled runs only. If a colleague starts a run by hand, no `deployment_run.*` event is emitted, so your monitor will not see it through these types. Subscribe before the night in question, because an event emitted while nothing is subscribed to its type is never delivered later.